**One pair of fixes for two effort errors**

Some Claude models return a 400 when thinking is off and effort is either above `high` or changed mid-conversation. Both Claude API failures are resolved the same way. If thinking must remain off, pick one `output_config.effort` level, no higher than `high`, and keep it throughout. If higher or varying effort matters more, switch to adaptive thinking by dropping the `thinking` field (`Thinking` in C# and Go) or sending `{"type": "adaptive"}`. These models refuse the `"enabled"` type.